**Still pinned to `claude-haiku-4-5-20251001`. Is multilingual support only for the newest Claude models, and is it production-ready?**

Your pinned model is covered, and multilingual support on Claude Platform has stable status. Supported models include `claude-fable-5-2`, `claude-mythos-5-2`, `claude-opus-5-6`, `claude-sonnet-5-6` and `claude-haiku-5-5`, along with earlier models such as `claude-haiku-4-5-20251001`, `claude-sonnet-4-6` and `claude-opus-4-5-20251101`.

The stable status applies on each of these platforms:

- Claude API
- Amazon Bedrock
- Amazon Bedrock (bedrock-runtime)
- Claude Platform on AWS
- Claude Models on Google Cloud (Anthropic managed)
- Claude Models on Google Cloud (Google managed)
- Microsoft Foundry

Staying on that Haiku 4.5 model ID does not shut you out of multilingual use, though performance varies by language, so test the ones you serve.